HMAC signature verification is one half of working with webhooks in Claude Managed Agents, and endpoint registration is the other. The developer registers a webhook endpoint and verifies the HMAC signatures. The webhook feature also defines which event types are supported and what the delivery semantics are. For self-hosted sandboxes in the same product, webhooks appear again in the form of webhook-driven wake.